The draft announcement "Streamable HTTP recommended for new MCP servers", found in the GitHub repository anthropics/claude-ai-mcp, states that "Claude.ai's MCP integration is optimizing for Streamable HTTP as the primary transport." MCP is the Model Context Protocol, and the transport being deprecated in the draft is SSE (Server-Sent Events). This statement belongs to a document whose status is still "Draft - needs comms review".